`max_requests` in a Python `pause_turn` retry loop caps how many Claude Messages API requests are sent to finish a turn that uses server tools. `pause_turn` is the stop reason for a server-side loop that reached its iteration limit. With `max_requests=5`, a turn that is still paused after the fifth request makes the loop exit and return its last response. The caller can therefore receive a response whose `stop_reason` remains `pause_turn`, and it should check the field before treating the result as finished.